A computer science student finishes her first run of the tests that come with a tutorial on turning plain-English questions into SQL. Some of them are marked as failures, and she assumes she broke something during setup.

Failures alone do not show that. The tutorial is the Text-to-SQL cookbook in Anthropic's claude-cookbooks repository, and its tests run through Promptfoo, an evaluation tool. The authors state in the evaluation README: "Not every test will pass out of the box - we've designed the evaluation to be moderately challenging." A run with some failing tests therefore matches how the suite was built. To see her results, she can run this command after the evaluation:

```
npx promptfoo@latest view
```